Now and then a screenwriting app for crime dramas shows writers an empty reply late in a long session. Its code decides that the API has paused to summarize by testing `response.stop_reason == "compaction"`, and in those cases the test was false.

The app uses threshold compaction, the beta Messages API feature (header `compact-2026-01-12`) that summarizes older context at a token trigger, with `"pause_after_compaction": True` in its `compact_20260112` edit. When safeguards block the summary, `stop_reason` is `"refusal"` and not `"compaction"`, so the stop reason alone misses the event. The dependable test is to search the content for the block. In the Python SDK:

```python
compaction_block = next(
    (block for block in response.content if block.type == "compaction"), None
)
```

Any result other than `None` means the request paused at compaction and must be continued. The app then checks `compaction_block.content` to learn whether a summary exists.